**My model generates little web pages, and I attach them to the hillclimb report. Will I see the rendered page or raw markup?**

With `kind: "html"` you see the rendered page. The hillclimb `report.html` displays `html` attachments from `state.json` (schema v2) inside a sandboxed iframe that scrolls. The `<pre>` treatment is used for the `code`, `text` and `json` kinds. For completeness, `image` and `svg` attachments are drawn inline, and a `pdf` opens in a scrollable embed that uses the browser's native viewer.

```json
{ "kind": "html", "ref": "outputs/landing.html" }
```

A path has to be under 2 MB to be inlined at build time; a larger one gets a download chip.